**`worktree_path` input to `WorktreeRemove`**

`worktree_path` is the field that a Claude Code `WorktreeRemove` hook receives on top of the common input fields. It holds the absolute path to the worktree being removed.

```json
{
  "session_id": "abc123",
  "transcript_path": "/Users/.../.claude/projects/.../00893aaf-19fa-41d2-8238-13269b9b3ca0.jsonl",
  "cwd": "/Users/...",
  "hook_event_name": "WorktreeRemove",
  "worktree_path": "/Users/.../my-project/.claude/worktrees/feature-auth"
}
```

The event runs when Claude Code cleans up a worktree that a `WorktreeCreate` hook made. Any JSON output fields the hook returns, such as `systemMessage` and `continue`, are discarded.